# Comparison: What Leaving a Setting Out Does in `anthropic_beta_agent`

Omitting an optional setting has different effects across `anthropic_beta_agent`, the Anthropic Terraform provider's resource for a Claude Managed Agents agent. Four settings show the differences.

**`model.effort`** controls how hard Claude works on each inference call. Its options are `low`, `medium`, `high`, `xhigh` and `max`, each written as a nested block, as in `effort = { high = {} }`. Left out at creation, it resolves to the per-model default. Left out of an update, it keeps its stored value, unless the model `id` changes.

**`model.speed`** is the inference speed mode, either `"standard"` or `"fast"`. The default is `"standard"`. Deleting the line from a configuration keeps the current value until the model `id` changes. The `fast` mode generates output tokens significantly faster at premium pricing. It is not supported by all models, and an invalid combination is rejected at create time.

**`model.inference_geo`** names the geographic region for model inference and behaves in the opposite way on update. An update replaces `model` as a whole object, so a configuration without `inference_geo` clears the value. While the field is unset, requests fall through to the workspace's `default_inference_geo`.

**`execution_identity`**, a top-level argument, sets the execution principal for runs of the agent. Three inputs give the same result and store the default: omitting the argument, sending null, or sending `{"type": "service_account"}`.

Removing `effort`, `speed` and `inference_geo` from an existing agent while keeping the same model `id` therefore leaves effort and speed as they were and clears the region.